Command by Asana, a product for managing large engineering teams, keeps cycle data all in one place. A manager can therefore ask in chat why a release is off track and what tradeoffs would bring it back, and Command answers from the data with what's driving the signal and which changes to trade. All of it is exposed through Asana's MCP server, the connection that lets an assistant like Claude read it. According to Anthropic's September 29, 2026 article, someone like Chief Product Officer Arnab Bose or his CTO counterpart can ask Claude what's on track without opening Command.